**Enabling fast mode on `bedrock` or a gateway in another format**

A self-hosted Claude Managed Agents server that uses `bedrock` does not accept fast mode until you enable it, and neither does one behind a model gateway whose format is something other than `anthropic-messages`. First confirm that the provider really serves the model in fast mode. Then open that model's entry and give `fast_supported` the value `true`. The change is made per model. Servers on the `vertex` provider have no fast mode to enable.